The practice profile of the legal-clinic plugin (Claude for Law School Clinics, in Anthropic's claude-for-legal repository) is a file stored at this path:

```
~/.claude/plugins/config/claude-for-legal/legal-clinic/CLAUDE.md
```

It is not static, and it improves as the plugin is used. The plugin's skills tell the user when an output relied on a default that should be tuned. Three ways of updating the profile are available: re-running setup, editing the file directly, or telling a skill to record a new position.